A vault is a collection of credentials, registered once and afterwards referenced by its ID. In Claude Managed Agents (beta), vaults are how a session obtains credentials for the Model Context Protocol (MCP) servers that its agent declares. The IDs go in the `vault_ids` list at session creation, as this Python SDK call shows with an existing agent, environment and vault:

```python
session = client.beta.sessions.create(
    agent=agent.id,
    environment_id=environment.id,
    vault_ids=[vault.id],
)
```